**One argument fewer: tool confirmation, outcome, and roster constructors in Go**

Calls that build a user tool confirmation, a define-outcome event, or a multiagent roster entry for beta Managed Agents pass one argument fewer in Claude Go SDK v2. API version `2026-10-21` arrives with SDK changes that turn required one-value fields into constants, so the `type_` argument is dropped. Remove it from `BetaManagedAgentsEventParamsOfUserToolConfirmation`, `BetaManagedAgentsEventParamsOfUserDefineOutcome`, and `BetaManagedAgentsDeploymentInitialEventParamsOfUserDefineOutcome`. Do the same for `BetaManagedAgentsMultiagentRosterEntryParamsOfBetaManagedAgentsAgent` and `BetaManagedAgentsMultiagentRosterEntryParamsOfBetaManagedAgentsAdvisor`, which are the latest spellings; older v2 versions name them with a trailing `s` (`...Agents` and `...Advisors`).